**Decision record: why BlueFlame AI chose Claude**

*Context.* BlueFlame AI builds an analysis platform for lean investment teams. It selected Claude specifically to meet the stringent requirements of financial institutions. Anthropic's case study of BlueFlame records the considerations below and does not name the Claude model version involved.

*Consideration 1: trust and security.* CTO Ed Chu started from the customers' attitude to risk. "Financial institutions have very low risk tolerance," he said. His assessment of the vendor followed: "From a trust and security perspective, Anthropic was clearly ahead of the competition."

*Consideration 2: consistency and reliability.* These two qualities were paramount in the choice. According to Chu, BlueFlame's clients expect deterministic outcomes, meaning results that don't vary by chance, and they can't afford randomness in their analysis. The evidence he cited was BlueFlame's own evaluation: "Through our testing, Claude has proven to be consistently reliable."

*Consideration 3: reading charts and graphs.* BlueFlame analyzes financial documents that are rich with charts and graphs. Claude's vision capabilities, its ability to interpret visual content, were crucial for that work.

*Outcome.* BlueFlame built its platform on Claude and views the partnership with Anthropic as crucial to realizing its long-term vision. COO and co-founder Henry Lindemann described a division of roles in which Anthropic supplies horizontal technology, which is general in purpose, and BlueFlame supplies a vertical application, which is made for one industry. In his words, the pairing "delivers the best of both worlds to clients."